# Code review: adding a Google Cloud credential to a Claude Tag bundle

**Context.** A shell script uses the Claude Tag API (beta, Claude Enterprise plans) to give a bundle, the set of resources attached to a Slack channel, a Google Cloud service account credential. It posts a heredoc body to `/v1/organizations/claude_tag/bundles/$BUNDLE_ID/credentials` and discards the response. The `auth` part under review reads:

```bash
"auth": {
  "type": "gcp_service_account_key",
  "key": $(cat key.json)
}
```

**Comment 1: `key` must be a string.** The `cat` call pastes the key file in as a nested JSON object. The API wants the file's text sent as a JSON string. Inside a heredoc, `jq` does the conversion:

```bash
"key": $(jq -Rs . key.json)
```

The same rule covers the `private_key` field of `oauth2_jwt_bearer` credentials.

**Comment 2: `scope` is missing.** A `gcp_service_account_key` credential takes both `key` and `scope`. Only `subject` is optional. Add `scope` inside `auth`, beside `type`.

**Comment 3: check the rest of the body.** Besides `auth`, the request carries `display_name` and `allowed_hosts`, the list of hosts that the credential is sent to. Confirm that both are present.

**Comment 4: stop discarding the response.** It contains the credential's `id`, and the script will need that value to change the credential later. The secret itself is never returned, so the API can't serve as a place to read the key back.

**Comment 5: review the service account's permissions.** Once this credential is in the bundle, anyone who can work with Claude where the bundle applies can have Claude use it. Trim the account to the access that Claude needs.